**Briefing: results reported for Apollo's Claude-powered messaging**

Apollo, a sales engagement platform, uses Claude for AI-written sales messages. The figures below appear in Anthropic's customer story about Apollo, and each one is attributed to whoever reported it.

| Measure | Figure | Reported by |
|---|---|---|
| Volume | 5M+ Claude-powered messaging actions per month | Anthropic's story |
| Meeting bookings | 35% boost with Claude-powered messaging | Anthropic's story |
| Meetings versus traditional email | 1.35x more | Tyler Phillips, AI Product Lead at Apollo |
| Customer retention | 15% increase | Anthropic's story |
| Retention after Claude 3.5 Haiku went into production | from 20% to 23% | Tyler Phillips |
| Email writing time | cut by 80% | Dan Vovan, FLO EV Charging |
| Prospecting time | cut by almost 40% | Conner Eagleton, Qualytics |
| Engagement with key accounts | up about 20% | Jesse D'Agostino, Growth Marketing Firm |

**Meetings.** Phillips compared two groups of sales reps, those using Claude-powered messaging and those using traditional email methods. The first group booked 1.35x more meetings.

**Retention.** A move from 20% to 23% is three percentage points, which works out to 15% of the starting rate. The claim about cause is Phillips's: he called the rise "solely driven by the model change."

**Customer statements.** The last three rows come from individual Apollo users. Vovan credited Apollo's email creation tool, and Eagleton credited Apollo's AI prospecting tools. D'Agostino said that Apollo.io's AI Copywriter tool had saved him countless hours, and that his engagement rates jumped after he implemented the tools.